`messages.append()` runs twice in each pass of a hand-written Python agentic loop for the Claude API. The first call adds Claude's response as the assistant turn. The second adds a user turn holding `tool_results`, a list with one `tool_result` for every `tool_use` block (tool request) in that response. Only then does the next request go out:

```python
messages.append({"role": "assistant", "content": response.content})
messages.append({"role": "user", "content": tool_results})

response = client.messages.create(
    model="claude-opus-5-6",
    max_tokens=1024,
    tools=tools,
    messages=messages,
)
```